**Q: My understanding is that a Claude Code cloud session is fire-and-forget: once I launch it from Claude Desktop, I wait for the end result. Is that right?**

That's mistaken. A cloud session runs on Anthropic-managed infrastructure by default and keeps going when the app is closed, but you can check back at any time to see its progress or steer Claude in a different direction. If a refactor heads the wrong way halfway through, you can redirect it before it finishes.

You aren't limited to the Desktop app for keeping watch, either. Cloud sessions can also be monitored from claude.ai/code or from the Claude mobile app.